The full-detail text, a system prompt addition that tells Claude Opus 5.6 never to shorten written work by leaving points out, has a measured price. In Anthropic's testing, responses to legal and research tasks grew 25–35 percent longer and became 15–25 percent more expensive once it was added. The benefit in the same testing was more complete legal work. Those increases are the reason the text is reserved for cases that need the extra detail and kept out of default prompts.